Simpler creation and execution of tools was the aim of a beta that Anthropic shipped for the Claude API client SDKs on September 17, 2025. Developers writing in TypeScript or Python gained a tool runner for automated handling of tools within a conversation, together with validation of tool inputs that was type-safe. Anthropic released these capabilities under the name tool helpers, for those two SDKs.